Claude can understand images in common formats, as Anthropic's Claude product overview page states in its list of file types. The page names six extensions: .png, .jpg, .jpeg, .gif, .svg and .webp. It introduces them with the words "Common formats like", so these six are given as examples of the image formats that Claude handles.